# Code review: a product-rating schema with `minimum` in the Claude Rust SDK

The change under review sends a review text to `claude-opus-5-6` and uses structured outputs, which make Claude's response follow a JSON schema included in the request. The schema is raw JSON instead of a Rust type.

```rust
let client = Client::from_env()?;

let format = JsonOutputFormat::new(json!({
    "type": "object",
    "properties": {
        "product": { "type": "string" },
        "stars": { "type": "integer", "minimum": 1 },
    },
    "required": ["product", "stars"],
    "additionalProperties": false,
}));

let params = MessageCreateParams::builder()
    .model(Model::ClaudeOpus5_6)
    .max_tokens(1024)
    .messages([MessageParam::user(prompt)])
    .build();
let response = client.messages().create(params).await?;
```

**Blocking: the format is never attached.** `JsonOutputFormat::new(json!({...}))` only builds the value. The request carries it once the builder chain includes this call before `.build()`:

```rust
.output_config(OutputConfig::new().format(format))
```

**Blocking: `minimum` is a constraint that the API does not support.** Unsupported schema features return a 400 error. Deleting the keyword is one fix. To keep the rule in the schema's text, pass the schema through `anthropic::json_schema::transform()` before it is sent; that function relocates unsupported constraints into field descriptions.

**Imports.** The fix needs `OutputConfig`, which lives in `anthropic::types::messages` with the other four types. The `json!` macro comes from `serde_json`.

```rust
use anthropic::{
    Client,
    types::messages::{JsonOutputFormat, MessageCreateParams, MessageParam, Model, OutputConfig},
};
use serde_json::json;
```

**Approved as written.** Creating the client with `Client::from_env()?`, setting model, token limit and messages on `MessageCreateParams::builder()`, and awaiting `client.messages().create(params)` all match the SDK's request pattern. `additionalProperties` is already `false` on the only object.